**Briefing: how a demand letter's own words can hurt the sender**

Three of the strategic questions in `/demand-intake`, a skill in the litigation-legal plugin of Anthropic's claude-for-legal repository, concern harm that the text of a letter can cause. They are raised before any drafting.

**Settlement-communication posture (question 12).** Claude is directed to research which protections for settlement communications apply in the forum: FRE 408 (Federal Rule of Evidence 408) in federal court, and the state equivalent elsewhere. It must then work out whether the letter is a settlement communication that should be protected or an assertion of rights that shouldn't be. A heading alone does not decide this. In the skill's words, "Protection attaches from conduct and context, not merely from labeling," which makes the marker "a belt-and-suspenders choice." For a letter meant to be protected, the draft both includes the marker and is organized so that a discussion of compromise forms its substance.

**Privilege filters (question 13).** The user names internal analysis that must not reach the page. Listed examples are unverified facts, doubts about the case, strategic reasoning and prior settlement discussions. According to the skill, a single badly worded sentence can waive privilege on related analysis.

**Admission and accord-and-satisfaction risk (question 14).** Two checks apply. The first asks whether the counterparty could later present anything in the letter as an admission of fact or liability. The second asks whether the demand might inadvertently satisfy, or purport to accept, a separate claim. To illustrate accord and satisfaction, the skill notes that cashing a check marked "payment in full" can end a disputed debt.